The legal operations manager at a freight company already pays for software that tracks the department's cases. When a litigator asks to install a new tool, he wants to know whether the existing system would have to go. For the Litigation Counsel Plugin (`litigation-legal`) in Anthropic's anthropics/claude-for-legal repository, the answer is no.

The plugin's README describes it as "a thinking partner, not a matter management system." If a team has LawVu, SimpleLegal or Onit, the plugin does not replace them. It sits alongside them as the lawyer's structured reasoning layer. The intended users are counsel who own many matters at once, most of which are run by outside firms. The manager can therefore keep the tracking software in place and treat the plugin as support for how his litigator reasons through the portfolio.